**Four Habits to Unlearn When Scripting With `ant`**

Experience with other tools can mislead people who automate the Claude API through the `ant` CLI. Each habit below comes with its replacement.

**Assuming that "pretty" means pretty-printed JSON.** `--format pretty` draws a box around the response for human eyes, and a JSON parser cannot read it. Indented JSON comes from `auto` or `json`. The remaining choices among the seven formats are `jsonl`, `yaml`, `raw` and `explore`.

**Writing a paging loop and filtering indented output.** List commands fetch further pages automatically. For parsing, choose `--format jsonl`, where each item occupies one line of JSON and `grep` or `head` therefore returns it intact:

```bash
ant beta:agents list --format jsonl | grep "Coding Assistant"
```

**Reading exit code 1 as "nothing happened."** The `--transform` flag reshapes a response with a GJSON path, and a path that matches nothing in a response body ends the command with code 1. By then `ant` has sent the request, so a command that creates or changes a resource has still created or changed it. Read the body printed to stderr before running the command again.

**Using `--base-url` for every destination.** That flag overrides the API base URL, but Claude Models on Google Cloud (Anthropic managed) has its own settings. For that platform, use `--google-cloud-project`, `--google-cloud-workspace-id`, `--google-cloud-location` and `--google-cloud-base-url` instead of `--base-url` and `--workspace-id`.